**If blocking a host in Claude Tag stops new credentials from being added, it must disable the ones we already have too, right?**

That doesn't follow, because the two cases are handled separately. When one of your Bundles blocks a host on port 443, an attempt to add a credential for it fails with `credential_host_restricted`. A credential that already exists instead follows the order of precedence, the rule that resolves requests matched by several entries or credentials. That order puts a channel's Bundles ahead of its workspace's Bundles, and a block entry wins at the same level. Check where the block and the credential each sit to know which applies. The Claude Tag API is a beta feature for Claude Enterprise organizations only.